**Turning on Bash sandboxing in Claude Code**

Bash sandboxing, which limits where Claude's shell commands can write and connect, is turned on in three stages. Start by choosing one of the two sandbox modes, regular permissions or auto-allow. Next, enable sandboxing either for one project, using the `/sandbox` command, or across projects, by adding this to `~/.claude/settings.json`:

```json
{
  "sandbox": {
    "enabled": true
  }
}
```

Finally, run two test commands that the sandbox blocks to check that it works.